**Bringing SaaS and AI security context into Claude**

A security team that wants Claude working against its own Reco tenant during an investigation can get a direct connection through an MCP (Model Context Protocol) server that Reco provides. The Claude marketplace carries this connector under the name Reco, with an "Add to Claude" link, and summarizes its purpose in one line: "SaaS & AI security context for AI-native investigations."